The newly promoted lead of a customer support team has to run an idea session and a weekly meeting, and she has never structured either. She would prefer a ready-made process to an empty canvas.

MindMeister, the mind map tool listed as a plugin in the Claude marketplace, offers what it calls template skills. These are pre-built workflows, and MindMeister presents them as a way to "Get started fast." The named subjects are brainstorming, OKR planning, strategic frameworks, lesson plans and team meetings, and MindMeister adds "and more", so others exist beyond these five. Since the workflow is already built, the team lead does not need to design the process herself. The brainstorming workflow matches her idea session and the team meetings workflow matches her weekly gathering, while OKR planning is there if she is later asked to set goals.